Dmitri, a game designer at a studio on Claude's Team plan, is sketching a puzzle mechanic that is too early to show around. He has been keeping his notes in a local text file because he isn't sure whether coworkers can see what he puts into Claude.

A private Claude project gives him a place to work alone. Project visibility is available on Team or Enterprise plans, and the setting he needs is "Only people invited." Choosing it keeps the project private, so Dmitri is the only user with access by default.

The restriction covers all content within the project: chats, project knowledge, and artifacts. Other members of the studio cannot reach any of it unless they are explicitly invited. When the idea is ready for feedback, he can invite particular colleagues from his organization.